Five years is the window for historical growth, stated as a compound annual growth rate (CAGR), when sizing a market with Anthropic's landscape-report skill. Beside that figure go a sourced total addressable market (TAM), a growth forecast with its key assumptions spelled out, and a breakdown of the market by customer type, end market, geography and product. This checklist is the Market Size & Growth part of sector-overview, a market-researcher skill in the anthropics/financial-services GitHub repository.